**Q: Once Claude finishes building the workbook of unknown TRES addresses, what is it supposed to report back to me? Just a file, or some numbers too?**

Both, along with an explanation. The `tres-export-3rd-party-contacts` skill in the TRES Finance plugin for Claude Code tells Claude to present the file with a brief summary of three things: how many unique unidentified addresses were found, the total number of transactions involving those addresses, and a link to the XLSX file. After the summary, the skill has Claude explain what each of the two tabs is for. "Contacts" is the import-ready sheet to be labeled, and "Address details" is the reference tab with network and activity data.